**Q: I'm dreading a long list of individual complaints if I ask for an audit of our catalog. How is the commerce-agents merchant agent supposed to present what it finds?**

The catalog-listings skill in Anthropic's anthropics/commerce-agents repository is written to avoid that kind of list. It tells Claude to rank the audit findings by impact, to attach a fix to each one, and to group them by kind of fix. The stated purpose is that "the operator approves a pattern instead of working through complaints one at a time." Listings that need the same sort of repair appear together, and each finding arrives with its proposed remedy.